**Q: Do `ant auth login` sessions last forever as long as I keep using them? I figured each refresh pushes the expiry back.**

They don't. The refresh token behind a login profile in `ant`, the CLI for the Claude API, eventually hard-expires, and its expiry does not slide forward with use. Running commands constantly won't keep it alive past that point.

So when a profile that used to work starts failing authentication, log in again before you debug anything else:

```sh
ant auth login --profile <name>
```

One exception applies: if the failures come from the Ruby gem, check the Ruby SDK's own guidance first. Interactive login is meant for development on your own machine; CI, servers and containers should use Workload Identity Federation instead.